**`claude auth login` when a Claude apps gateway sign-in is required**

`claude auth login` normally accepts flags such as `--email`, `--sso` and `--console`, but it must be run without any of them when managed settings require signing in through the Claude apps gateway, the self-hosted server that administrators place in front of Claude Code for SSO and policy. Run it in a terminal, on Claude Code v2.1.316 or later:

```bash
claude auth login
```

Should the command direct you to `/login`, start `claude` and enter `/login` inside the session.